Planning to evaluate several pull requests from one large codebase, a security consultant worries about downloading the whole project again for every run and cleaning up the copies by hand. The SAST (Static Application Security Testing) Evaluation Tool in the GitHub repository anthropics/claude-code-security-review addresses this by using git worktrees for efficient repository management. It clones the repository once as a base. For each PR evaluation it then creates a lightweight worktree and runs the SAST audit inside that PR-specific worktree. Cleanup of the worktrees is handled automatically, so he does not need to remove them himself. This design is the reason the tool requires Git 2.20+, which is listed for worktree support. Repositories are cloned and stored under `~/code/audit` unless `--work-dir PATH` names another directory.